**I lead a platform team, and a colleague told me Mercari's agent work raised pull request throughput roughly 1.6 times for every engineer in the company. Is that correct?**

The number matches, but the scope is narrower than your colleague said. According to the description of Yu Nakai's Code w/ Claude 2026 session, "Toward human-on-the-loop: How Mercari is transforming our software development into AI-native," Mercari's Agent-Spec Driven Development (ASDD) and Agent Harness lifted PR (pull request) throughput about 1.6x for high-AI-usage engineers. The figure is approximate, written as "~1.6x," and it is attached to that group of heavy AI users. When citing it, keep the "high-AI-usage engineers" condition and attribute the claim to the session description.